Putting a Claude conversation on a message thread brings the whole of it under the thread's own retention, and tool calls that are still running are no exception. Message threads are not eligible for zero data retention (ZDR). Away from a thread, the Messages API feature for deferring a slow tool's result adds no storage itself. That feature, async tools, is ZDR eligible, subject to the restrictions on Covered Models.